`seen`, `calls`, `states` and `tasks` hold the bookkeeping of the Claude Managed Agents (beta) TypeScript reference custom tool loop. `seen` stores processed event IDs. `calls` maps IDs to `agent.custom_tool_use`, `agent.tool_use` and `agent.mcp_tool_use` events, a union the loop names `ToolCall`. `states` keeps each call's confirmation result or `"closed"`, and `tasks` keeps an `AbortController` per step. For a call missing from `states`, the loop reads `evaluated_permission` from the call's event.

```typescript
const seen = new Set<string>();
const calls = new Map<string, ToolCall>();
const states = new Map<string, string>();
const tasks = new Map<string, AbortController>();
```